Someone building a furniture-assembly help bot on the Claude API wants to improve its prompt over several rounds while keeping part of the eval aside as an honest check. Her first idea is to sort the cases by their current score and cut the list in two.

That cut should not be made. When an eval is hillclimbed (improved round by round) with a train/test split, train and test must be the same population. Draw the split at random, stratified by `tags[0]`, the first tag on each case, and never by baseline score.

If her first tags are "desks", "beds" and "shelving", she shuffles the cases within each tag and assigns a share of every group to train and the rest to test. She then checks at baseline that the two means agree within noise, and re-draws before round 1 if they don't.